**Some of our MCP auto-connect events say "claude" and others say "sso". What's the difference?**

Those are the two values of `managed_auth_mode`, and they tell you who issues the identity assertions in enterprise managed authorization (auto-connect). With "claude", the mode is Claude-issued auth, and Claude issues the assertions. With "sso", the mode is IdP-managed auth, and your organization's identity provider issues them. The field appears on two activities in the Compliance API feed (`GET /v1/compliance/activities`). On `mcp_server_managed_auth_issuer_registered` it gives the mode of an administrator's request that an authorization server trust an issuer. On `mcp_server_managed_auth_token_exchanged` it gives the mode used when a user attempted to obtain an access token for an MCP server.